**Q: I'm new to this. I got the Chief of Staff agent from the agent-sdk-workshop running, but which file do I edit, and what am I meant to change?**

Open `config.py`, which is your workspace in the Chief of Staff breakout of Anthropic's agent-sdk-workshop. It has two things to change. The first is component selection: which tools the agent has and which sub-agents (helper agents it can delegate to) are enabled. You start with the `schedule`, `knowledge` and `memory` tools plus the `summarizer` and `writer` sub-agents, and you can add or remove components. The second is the system prompt, where you can add output structure, guardrails and prioritization rules. Most of the improvement comes from the prompt.